# Server-managed settings in Code sessions on the Claude API

Server-managed settings are one way to configure Claude Code directly, and Code sessions in Claude Desktop on third-party (3P) request them from Anthropic when the Claude API is the inference provider. The settings requested are those of the organization that owns the credential. This holds for three kinds of credential: an API key in the Claude Desktop configuration, an API key from a credential helper, and **Sign in with Claude Console**.